The payroll-prep skill, part of Anthropic's small-business plugin, specifies where the numbers for a payroll journal entry should come from. Claude is told to pull the final figures from the payroll provider where possible. Where the owner ran payroll manually, Claude asks the owner to confirm the final gross and tax amounts before posting the entry to the ledger. This guidance sits in the skill's Books Sync reference, under its rules on timing.